**Building a little command-line chat toy in Java. `createStreaming` hands me `RawMessageStreamEvent` objects, but all I want is the words. How do I dig those out?**

Narrow the events in two `flatMap` steps, then print. In the Anthropic Java SDK, the first step picks out content block delta events, which carry the incremental pieces of Claude's reply. The second picks the text deltas out of those, and `textDelta.text()` gives the text to print.

```java
try (StreamResponse<RawMessageStreamEvent> streamResponse = client.messages().createStreaming(params)) {
    streamResponse.stream()
        .flatMap(event -> event.contentBlockDelta().stream())
        .flatMap(deltaEvent -> deltaEvent.delta().text().stream())
        .forEach(textDelta -> System.out.print(textDelta.text()));
}
```

This shows the text as it arrives. If your chat loop also needs the finished message, don't concatenate those pieces. Create a `MessageAccumulator`, add `.peek(accumulator::accumulate)` ahead of the first `flatMap`, and call `accumulator.message()` after the stream has been read to its end.